**Reorganizing and finding who was left out**

After a merger, Samuel in HR systems has to place the inside-sales group under a different division in Zoom. He also wants a list of people who haven't been put in any group yet.

Two operations in the Teams tag of the Zoom Revenue Accelerator API do this:

```
PATCH /zra/team/{teamId}/parent_team     MoveTeam
GET   /zra/team/unassigned_team_users    ListUnassignedTeamUsers
```

`MoveTeam` moves a team to a new parent and uses its own `parent_team` subpath. It is separate from `PATCH /zra/team/{teamId}`, which updates the team name. `ListUnassignedTeamUsers` lists unassigned team users and has no `{teamId}` in its path. Both run on `https://api.zoom.us/v2`. The Revenue Accelerator reference in the Zoom plugin of `anthropics/knowledge-work-plugins` includes them and advises confirming each operation's scopes on API Hub.